The Dart and Flutter plugin for Claude, listed in the Claude plugin marketplace, installs Flutter/Dart Skills. Those skills include `dart-add-unit-test`, `dart-build-cli-app`, `dart-collect-coverage`, `dart-fix-runtime-errors`, `dart-generate-test-mocks` and `dart-migrate-to-checks-package`. Each of the six targets one kind of Dart development task, such as writing unit tests, building a command-line application or fixing a runtime error.